`international-expansion`, a skill in the employment-legal plugin of Anthropic's claude-for-legal repository, is reference material for international hiring that users do not invoke directly. Its frontmatter includes these lines:

```yaml
name: international-expansion
user-invocable: false
```

The skill's description says it is "Loaded by /expansion-kickoff and /expansion-update; not invoked directly." Those two commands are the way it comes into use.